**Q: Our code lives on a GitHub Enterprise Server instance and I have read access. Is that enough to point a Claude Code project at it?**

No, on both counts. A Claude Code project (public beta) that works on code needs that code hosted on github.com; GitHub Enterprise Server, GitLab, and Bitbucket don't meet the requirement. Read access also falls short, since the GitHub account you connected must have push access to the repository. There is a third requirement: the Claude GitHub App has to be installed on that repository. These GitHub prerequisites apply only when the project will work on code. For work that isn't code, such as analyzing a support-ticket export, you upload the documents instead of adding a repository.